"Can you save a private note with the following details?" opened a request that went on to list the note "Remember to buy milk and eggs.", the author John Doe (johndoe@gmail.com) and priority 4. From the word "private", Claude worked out a boolean argument: it called the `save_note` tool with `is_public` as False and `priority` as 4, plus the text, name and email. This inference from natural language was recorded in the test run of the Claude Cookbook's Python recipe on Pydantic tool use (April 12, 2024), which sets `MODEL_NAME = "claude-opus-5-5"`.